# The portfolio-status skill: one read of a litigation docket

An in-house litigator often owns many matters at once, and the question "where do we stand" can come at any moment. The portfolio-status skill, invoked as `/portfolio-status`, exists for that question. It belongs to the litigation-legal plugin in claude-for-legal, a GitHub repository published by Anthropic, and it condenses the counsel's portfolio into six things: risk distribution, upcoming deadlines, stale matters, materiality totals, stage distribution and flagged anomalies.

The skill is meant for requests such as "where do we stand" or "how many open matters", and for any request for status across all active matters. Its stated purpose is to answer three questions in one read: what counsel owns right now, what needs attention, and what is slipping. The output is built to be scanned, on the assumption that the reader has three minutes before their next call.

Two files feed the rollup. The matter log, which the skill treats as its source of truth, lives here:

```
~/.claude/plugins/config/claude-for-legal/litigation-legal/matters/_log.yaml
```

The second file holds the risk calibration, which the skill needs in order to interpret the risk and materiality fields of the log correctly:

```
~/.claude/plugins/config/claude-for-legal/litigation-legal/CLAUDE.md
```

The skill is explicit about its limits. It makes no decisions: it brings forward what needs attention, and the user sets the priorities. Nor is it a substitute for a real matter management system. In its own words, the result is "a working-memory rollup, not a system of record."